The National Domestic Workers Alliance (NDWA) is an organization that represents nannies, house cleaners, and home care workers. This workforce numbers an estimated 2.2 million people. Its members often work in isolation, they have no HR department, and they have few of the protections that other workers take for granted. NDWA built the Claude-based support tool Ask Aya for these workers.